**Q: A teammate told me a `.catch` handler in a Claude Code mod only gets one second to run. Is that still right? I'd like to do a bit more work in mine.**

It depends on your Claude Code version. Your teammate's number is correct for versions earlier than v2.1.339, where a `.catch` handler's execution time is limited to 1 second. On v2.1.339 or later, the limit is 15 seconds.

This limit is separate from the one on a hook's own execution time for an event, which is 40 seconds on v2.1.339 or later and 10 seconds before that. If people will run your mod on versions older than v2.1.339, write the `.catch` handler to finish within 1 second.